**`DateAxis` charts in openpyxl**

A `DateAxis` on an openpyxl chart comes with one extra requirement in Anthropic's xlsx skill, the set of instructions Claude loads for spreadsheet work. The y axis's `crossAx` must be set to 500:

```python
chart.y_axis.crossAx = 500
```

If that line is left out, Excel may offer to repair the file.